**Q: We moved to v1 of Claude Code Action and miss the status comments we had in v0.x. Can we get them back for PR reviews?**

You can, by setting `track_progress: true` on `anthropics/claude-code-action@v1`. The Claude Code Action solutions guide says this gives PR reviews tracking comments like those in v0.x:

```yaml
- uses: anthropics/claude-code-action@v1
  with:
    anthropic_api_key: ${{ secrets.ANTHROPIC_API_KEY }}
    track_progress: true
```

The guide's tracking example, named "Claude Auto Review with Tracking", also listens to more events than its basic example does. The basic one uses only `opened` and `synchronize`, while the tracking one adds `ready_for_review` and `reopened`:

```yaml
on:
  pull_request:
    types: [opened, synchronize, ready_for_review, reopened]
```